**I've only got a handful of leads. Am I right that the lead-triage skill in the Small Business plugin will show me every one of them, not just a top few?**

Yes, provided the list has 10 leads or fewer. The lead-triage skill in Anthropic's Small Business plugin follows what it calls the "≤10 rule": a list of that size appears in full in the ranked output. The skill's happy-path example applies it to a sample list of seven, noting "7 leads → show all (≤10 rule)", and its output opens with "Here are your 7 leads, ranked by priority:". The example writes out the first three entries in detail and abbreviates entries 4–7 with a note that they follow the same format.